**`vsdkReportOperationLogs`**

`vsdkReportOperationLogs` is the Zoom Video SDK API operation that gets the operation logs report. It is a GET call on the base URL `https://api.zoom.us/v2`:

```
GET /videosdk/report/operationlogs
```

The final path segment is spelled `operationlogs`, with no underscore. Two neighboring report paths, `cloud_recording` and `webhook_logs`, do contain one. The operation appears under the Video SDK Reports tag in `video-sdk-api.md`, part of the partner-built Zoom plugin in anthropics/knowledge-work-plugins.